# Choosing a Skill for Vendor Work in Claude Cowork

Three skills are relevant when assessing a vendor in Claude Cowork. Two come with the Operations plugin, and the third is one that a team builds for itself.

| Need | Skill | Origin |
|---|---|---|
| Risks scored by likelihood and impact, with owned mitigations | `/risk-assessment` | Operations plugin |
| Cost analysis, risk assessment and a recommendation on a vendor | `/vendor-review` | Operations plugin |
| A review that follows the team's own standards | `/vendor-risk` | Created by the user |

**Choose `/risk-assessment`** when the question is about operational risk. It identifies, assesses and mitigates such risks, giving each one a likelihood and impact score and listing mitigations with owners.

**Choose `/vendor-review`** when cost matters alongside risk, since it evaluates a vendor on both and ends with a recommendation.

**Build `/vendor-risk`** when reviews must apply house rules. During a vendor review, tell Claude those rules, such as the controls you treat as deal-breakers and the memo format you use. Then send:

```
Make what we've done in this task so far into a skill called /vendor-risk.
```

Review the resulting skill, and save it if Claude has not already done so.

The custom skill is also the one to share. It holds the team's risk tiers, deal-breaker controls and memo format, so procurement, security and legal score each vendor identically, and the approval chain gets a consistent memo regardless of who ran the review.